# Four wrong assumptions about customer-owned storage on Google Cloud

Customer-owned storage belongs to Enterprise Frontier Safeguards, a beta offering, and keeps a workspace's Sealed Safety Data in your own Google Cloud Storage bucket. Anthropic tracks the bucket with a record named External Storage (a storage destination in the Claude Console).

**"A European bucket moves inference to Europe."** The bucket's region decides where your cloud provider stores the bucket's objects and nothing more. Model inference and Anthropic's processing of your data happen where they otherwise would. Any region in the **Google Cloud region** list of the **Connect storage** dialog is usable. Because Anthropic's reads and writes come from `us-east5`, that region is recommended, and a different one can affect your network transfer costs.

**"Deleting the destination cleans up my project."** Only Anthropic's record goes away. The bucket stays in your Google Cloud project and so do Anthropic's grants, whether you click **Delete** in the Console or send the Admin API delete.

**"A record that no workspace has used always deletes on the first try."** Your organization's policy can block it. If the policy lists the bucket, the delete fails with `error.details.error_code` set to `external_storage_in_workspace_policy`. Open the Claude Console, remove the bucket from the policy, and send the delete once more.

**"A 503 on activation means my setup failed a check."** The activate request asks Anthropic to check your setup, and a 503 carrying no `error.details.error_code` says that the check couldn't run. The request that attaches a bucket to a workspace can return it too. Wait a few minutes and retry; a 503 that keeps coming back is a matter for your Anthropic account team.